**What order do I configure Keycloak in for Managed Agents grants, and which parts repeat?**

*New to this. Is the Keycloak setup for self-hosted Claude Managed Agents a one-time job? I'm also tempted to adjust some other settings while I'm in there.*

Only part of it is one-time. As the Keycloak administrator, you set up the realm once so that it accepts workload authorization grants, which are the grants your self-hosted Claude Managed Agents deployment signs. After that, you add the realm's scopes and its agents. Those two procedures recur: repeat the scope steps for each new scope of the MCP server, and the agent steps for each new agent.

Leave the other settings alone. Keep every Keycloak default that the setup steps don't explicitly change.